# How to Add a Local Filesystem MCP Server to a Claude Code Plugin

These steps follow the examples in the mcp-integration skill of the plugin-dev toolkit. They set up a stdio server, a Model Context Protocol (MCP) server that runs locally as a child process. The skill considers stdio best for local tools and custom servers, and it lists file system access, local database connections and NPM-packaged servers as use cases.

1. **Create the file.** Add `.mcp.json` at the plugin root.

2. **Add the server entry.** In the skill's `.mcp.json` example, a server name is a top-level key that holds settings such as `command`, `args` and `env`. The skill's stdio example has that shape:

```json
{
  "filesystem": {
    "command": "npx",
    "args": ["-y", "@modelcontextprotocol/server-filesystem", "/allowed/path"],
    "env": {
      "LOG_LEVEL": "debug"
    }
  }
}
```

3. **Replace the placeholder.** The value `/allowed/path` stands in for a real path. The `command` is `npx`, the package named in `args` is `@modelcontextprotocol/server-filesystem`, and the `env` block sets `LOG_LEVEL` to `debug`.

4. **Adjust the nesting if the entry goes in `plugin.json`.** There the server entry is placed under the `mcpServers` field, which sits alongside the plugin's `name` and `version`. A server shipped inside the plugin is addressed with `${CLAUDE_PLUGIN_ROOT}`, the plugin directory, as in `"command": "${CLAUDE_PLUGIN_ROOT}/servers/db-server"`.

5. **Leave process handling to Claude Code.** Claude Code spawns the server and manages it, with communication passing through stdin/stdout. The server terminates when Claude Code exits.